**Putting a user in a workspace and seeing who is there**

Two common administration jobs share the path /v1/organizations/workspaces/{workspace_id}/members. A POST brings a user into the workspace and produces a `BetaWorkspaceMember`, and a GET shows the membership as `SyncPage[BetaWorkspaceMember]`. With the Anthropic Python SDK, you pass the workspace ID first and call `add` for the former or `list` for the latter, both on the beta resource `client.beta.organization.workspaces.members`.

```python
# client: an Anthropic Python SDK client; params: request parameters
members = client.beta.organization.workspaces.members
member = members.add(workspace_id, **params)
page = members.list(workspace_id)
```